**`process_tool_calls`: a Python batch runner for browser use**

`process_tool_calls` is an example Python function that answers a turn from the Claude API's browser use tool (`browser_toolset_20260801`). It runs browser blocks in order through `handle`, your dispatcher for member tools. An exception becomes an error result and sets `failed`, so later blocks receive the not-executed text.

```python
NOT_EXECUTED = "Not executed: an earlier action in this turn failed."

def process_tool_calls(response, handle):
    tool_results = []
    failed = False
    for block in response.content:
        if block.type != "tool_use" or block.toolset_name != "browser":
            continue
        result = {
            "type": "tool_result",
            "tool_use_id": block.id,
            "toolset_name": "browser",
        }
        if failed:
            result["content"] = NOT_EXECUTED
            result["is_error"] = True
        else:
            try:
                result["content"] = handle(block.name, block.input)
            except Exception as err:
                result["content"] = f"Error: {err}"
                result["is_error"] = True
                failed = True
        tool_results.append(result)
    return tool_results
```